**Valuation range extraction in Task 4 of the initiating-coverage skill**

"Extract Valuation Ranges" is part D of Step 2 in Task 4 (Chart Generation) of the initiating-coverage skill, which belongs to the equity-research plugin in Anthropic's `anthropics/financial-services` GitHub repository. It pulls the valuation ranges from the Task 3 valuation so they can feed the football field chart, a horizontal bar chart with one low-to-high bar per valuation method. The example defines the methods, parallel low and high lists, a current price and a target price. All numbers shown are sample data.

```python
valuation_methods = ['DCF Analysis', 'Trading Comps\n(NTM)', 'Precedent\nTransactions']
valuation_low = [48, 45, 52]
valuation_high = [62, 57, 66]
current_price = 50
target_price = 55
```